A CMEK key (customer-managed encryption key, held in your key management service) starts protecting Claude data at a specific point: it covers data written after the key takes effect. Attaching it to a workspace on Claude Platform does one more thing, which is to lock that workspace's data retention setting. The attachment can't be reversed, because the key can't be removed or replaced afterward.